# Comparison: What the CLI, the SDK and Your Code Each Do in the Cloudflare Worker Demo

The Cloudflare Worker self-hosted sandbox demo in anthropics/claude-quickstarts divides its work among the `ant` CLI, the TypeScript SDK and the developer's own code.

**The CLI creates resources.** Running `ant apply .` from `managed-agents/self-hosted-sandboxes/webhook-demo/` is a one-time step. The agent is declared in `agents/webhook-demo.md` and the environment in `environments/webhook-demo.yaml`. The command displays a plan, waits for approval, creates both, and records the resulting IDs in `claude-lock.json`. One run serves all five webhook-started providers, because they use that same directory.

**The CLI also starts test sessions.** With the two IDs in shell variables, a session begins with an initial user message, and `npx wrangler tail` shows the Worker's logs:

```sh
ant beta:sessions create --agent "$agent" --environment-id "$environment" \
  --initial-event '{type: user.message, content: [{type: text, text: "Write hello.txt, read it back, then grep it."}]}'
npx wrangler tail
```

**The SDK and your code share the running of tools.** How they share it depends on the class, and a work item here means a session's entry in the environment's queue:

| | `SessionToolRunner` | `EnvironmentWorker` |
|---|---|---|
| Level | Lower-level | Composes the pieces for you |
| Tools | You pass your own | Handled by the class |
| Work item heartbeat and force-stop | Owned by your code | Handled by the class |
| Cloudflare Workers isolate | Used by this demo | Cannot run there |

The last row follows from a dependency: `EnvironmentWorker` pulls in `agent-toolset/node`, a Node-only module that a Workers isolate cannot run. The demo serves as the library-usage reference for `SessionToolRunner`.